**Text written to look like orders for Claude**

A web page, a GitHub pull request comment and a Slack conversation you want summarized have something in common: each can hold wording crafted to pass as instructions for Claude. Any of them may come up when Claude in Slack (Claude Tag) handles a task using your personal connectors, such as the calendar or email you added to your claude.ai account. The name for planting text of this kind is prompt injection, and Claude's design is to treat what it reads as material to weigh.